**Searching a large legal collection with Claude: summary indexed documents**

When a large language model has to answer questions about a collection of documents, the usual design is retrieval-augmented generation (RAG): the system first retrieves material relevant to the query, and the model then works from what was retrieved. A basic RAG setup might fall short in two situations. One is when the individual documents are large. The other is when retrieving precisely the right information is crucial.

Summary indexed documents is an advanced form of RAG for those situations. It lets you explore a large collection with Claude, and it ranks documents for retrieval more efficiently while consuming less context than traditional RAG methods do.

Claude is used twice, in a fixed order:

1. **Summarize.** Claude writes a concise summary of every document in the corpus.
2. **Rank.** Given the query being asked, Claude ranks how relevant each summary is to it.

Consider a firm holding a large set of long sublease agreements. A lawyer wants to find the agreements that deal with early termination. With summary indexed documents, Claude has already produced a short summary of each agreement, and it then judges those summaries against the lawyer's question to produce a ranking. The objects being ranked are the summaries, each standing in for its full agreement.

A code-based example of the technique appears in the summarization recipe in the Claude Cookbook, under its part on summary indexed documents.